The proposal to fold Ingrid's add-on into the main Model Context Protocol (MCP) specification reached Final this morning, and she is about to tidy up by retiring its folder.

It is too early. Under SEP-3392 (Extension Lifecycle, created 2026-09-25), when the Standards Track SEP promoting an extension to Core reaches Final, the specification text lands in the core draft. The extension keeps its current stage until R, the core protocol revision that contains the feature, is released as Current.

At that point it moves to `specification/archived/<name>`, with a notice at the top pointing to the core specification section and the SEP. Ingrid keeps the extension's final revision in the archived copy, because it remains the definition for earlier protocol revisions. From then on, every change is a core specification change. Other extensions in the same repository are not affected.